**Do people have to log in to GitHub again every time they launch Claude Desktop? And where does the token live?**

No repeat login is needed. With the local GitHub connector (the GitHub server bundled in Claude Desktop on third-party inference) and an entry that has a `clientId`, the token from the device-flow sign-in is kept encrypted on the user's device and reused. Reuse ends when the token is revoked, or when you change any of four fields in the `managedMcpServers` entry: `name`, `host`, `clientId`, or `scope`. That includes renaming the entry. A user who clicks **Disconnect** in connector settings deletes the token. If GitHub gives your app tokens that expire, Claude Desktop renews them without asking the user to sign in again.